"I have a good faith belief that use of the copyrighted material described above is not authorized by the copyright owner, its agent, or the law." With this sentence the sender of a DMCA takedown notice asserts a belief that neither the owner, the owner's agent nor the law permits the accused use. It is an adaptation of the statutory language of 17 U.S.C. §512(c)(3)(A), and it is the good-faith belief wording used by the takedown skill in the ip-legal plugin of Anthropic's claude-for-legal repository.